*Nervous about switching a Claude Managed Agents schedule back on. It's been paused for two weeks and normally fires every hour, so am I about to get hundreds of sessions at once?*

No flood is coming. UnpauseDeployment resumes the scheduled deployment from its next occurrence and performs no backfill, so the hourly firings that fell inside those two weeks are not made up.

```
POST /v1/deployments/{deployment_id}/unpause
```

After that call, the cron schedule triggers at its next due time and carries on from there. If you want work done before then, start a manual run with `POST /v1/deployments/{deployment_id}/run`. In Python or TypeScript, unpausing is `client.beta.deployments.unpause`, and the SDK supplies the required beta header, `anthropic-beta: managed-agents-2026-04-01`.